**Keeping customer accounts and credentials out of connector review**

A real customer's account is the wrong thing to hand a reviewer, and the developer portal is the wrong place to enter credentials. For a Claude connector that requires sign-in, the request for access arrives by email from the reviewer, and the developer answers it with an account meant for testing or a sandbox account. These rules apply to the hands-on test that forms part of Verified review for the Claude connectors directory.